**Before I log a single dollar figure for our Claude cost-reduction project, is there anything I should confirm first? We have an eval ready and plan to compare models and effort levels.**

Confirm that prompt caching is healthy. In an eval-driven cost-reduction search this check is Step 0, ahead of every other step. Caching is not one of the levers you search over, the way model and effort are. It is configuration that has to be working, because the accuracy of every later cost measurement depends on it.

The quick check has three parts: cache breakpoints are set, the cached prefix contains no dynamic content, and `cache_read_input_tokens` is nonzero in Claude API responses. Passing once is not enough, so run the same check again after each model or effort decision.